After hooks hold the value that a member (one browser operation) produced and decide what the driver hands back. On a beta browser toolset driver in the Anthropic Python or TypeScript SDK, the after hook sits below the parent call in an overridden `execute`, and it can return the result untouched or substitute another. This Python hook runs `get_page_text` output through `redact`, a function the developer writes, and leaves other members alone. Since the override makes all members count as implemented, disable unserved ones in `configs`.

```python
def execute(self, context, name, input):
    result = super().execute(context, name, input)
    return redact(result) if name == "get_page_text" else result
```